**The Website SEO Audit plugin shows "Verified" in the Claude marketplace. That means Anthropic built it, right?**

No. Website SEO Audit is made by Pagespool. "Verified" is the developer tier shown on the plugin's listing, and it is a statement about who the developer is. The marketplace explains the label this way: "Verified plugins come from developers whose identity Anthropic has verified." For this plugin, the label therefore tells you that Anthropic has verified the identity of its developer, while the "Made by" line on the same listing credits Pagespool as the maker.